"Stop the second export," a user tells a CRM assistant, but Claude has nothing to pass to the cancel tool. The app had acknowledged each slow export with a bare "OK".

These acknowledgments are running results, part of async tools on the Claude API: a `tool_result` with `"status": "running"` that answers a slow custom tool call before the work is done. Its `content` should state that the work is still running and identify the work:

```json
{
  "type": "tool_result",
  "tool_use_id": "toolu_01",
  "content": "Started export job 47. The export is still running.",
  "status": "running"
}
```

Claude needs that job ID whenever another of the app's tools accepts one, as the cancel tool does. When several calls run at once, repeat the ID in every late result, meaning the output sent afterward for the same call. That can help Claude match each output to its call.